**Q: Is `x-mcp-header` mandatory or not? I've heard both.**

Both are true, for different parties. `x-mcp-header` is a JSON Schema extension from SEP-2243 (a Model Context Protocol proposal for the Streamable HTTP transport, created 2026-02-04, now Final). A tool author places it on a property in the tool's schema to have that parameter mirrored into an HTTP header on `tools/call` requests.

For MCP servers it is optional, and existing tools that lack it keep working unchanged. For clients it is required: any client implementing the MCP version that includes this specification MUST support the feature. Since the SEP is preserved as the design at acceptance, confirm details against the current MCP specification.